Pre-built Claude plugins, published by Anthropic, cover common roles such as Sales, Finance and Legal. A plugin is a group of files that teaches Claude a job, and a pre-built one can be customized with a company's context to fit its needs better. Building a plugin from scratch is the alternative in three cases: existing plugins don't cover the workflow and customizing doesn't close the gap; the team wants its institutional knowledge packaged so everyone works from the same playbook; or Claude has to coordinate a particular combination of data sources, criteria and deliverable.